**`PostToolUse` prompt hooks returning `ok: false`**

`PostToolUse` is one of the Claude Code hook events that fire on tool calls inside the agentic loop, and it supports prompt hooks (`type: "prompt"`). When the evaluating model returns `ok: false` on this event, the default result is that the turn ends and the reason appears in the chat as a warning line. Setting `continueOnBlock: true` on the hook feeds the reason back to Claude and continues the turn instead.